A job that runs unattended, or that a team shares, shouldn't break because one person left the organization. If such a workload has to authenticate to the Claude API with a key, give it a service account key, since an individual's departure doesn't stop that type. The case is different when you are the tool's only operator: there, a personal Developer API key is the one to use.